**Allow for this session**

**Allow for this session** is a site approval choice in the built-in browser of Claude Desktop on third-party (3P). It covers the site within that session for up to 24 hours. In version 19.28495.1 or later, in a Code session on the device, the question about most sites offers it in place of **Allow once**, which covers a single page. Where the configuration key `mcpPersistentAlwaysAllowEnabled` is `false`, the question about a site offers **Allow once**.